A small software team runs a Zoom integration meant to stay up for years. Lately users have had to reconnect their accounts after restarts, and one meeting produced two identical records in the team's database.

Two rules in the Rivet SDK runbook of the partner-built Zoom plugin (Anthropic's `anthropics/knowledge-work-plugins` repository) speak to these symptoms in `@zoom/rivet` apps.

For long-lived integrations, the runbook says to persist OAuth tokens and state, meaning they are kept in storage that outlasts the running process.

It also says to keep event handlers idempotent, because of retries and duplicates. An idempotent handler produces the same result whether it processes a given event once or several times. The team should write its handler so that a retried or duplicated event does not create a second record.